**Confidently wrong despite full context**

When Claude has every relevant piece of context, visibly makes the effort and still misses, or stays confidently wrong no matter what more it is told, the signal is to move up a model size. Subtle bugs, architecture decisions and unfamiliar domains are typical cases. Ambiguous requests also favor the bigger model, since smaller ones succeed more reliably with precise, execution-directing instructions. Lydia Hallie sets out these criteria for picking a larger Claude model in "Choosing a Claude model and effort level in Claude Code," dated July 7, 2026.